# Migration guide: retiring a hand-written HTTP wrapper for the Anthropic TypeScript SDK

Teams that first called the Claude API through their own HTTP layer usually wrote a retry loop, a timer and some header parsing. After a move to `@anthropic-ai/sdk`, most of that code has a built-in counterpart.

**The retry loop.** The SDK retries without being asked. Connection failures, timeouts, 408 Request Timeout, 409 Conflict, 429 Too Many Requests and 5xx server errors are each retried up to twice, for three attempts in total. Change the count with `maxRetries`, either in `new Anthropic({ maxRetries: 0 })` or per call.

**The backoff calculation.** Between attempts the SDK waits for the period given in `retry-after`, or applies a short exponential backoff. It also reads `x-should-retry`, a `true` or `false` header that overrides whatever the status code would imply.

**The timer.** An old timer that wrapped the whole operation does not map directly onto `timeout`, which bounds each attempt separately. An attempt that runs over is retried, and `APIConnectionTimeoutError` (a subclass of `APIConnectionError`) is thrown only when the last attempt times out too.

**The header parsing.** The `request-id` header is copied to `_request_id` on the object that `client.messages.create()` returns. Keep that value for reports to Anthropic. On failures, the status and headers sit on the error, and both are `undefined` when no response arrived:

```typescript
import Anthropic from "@anthropic-ai/sdk";

const client = new Anthropic();

try {
  const message = await client.messages.create({
    max_tokens: 1024,
    messages: [{ role: "user", content: "Hello, Claude" }],
    model: "claude-opus-5-6"
  });
  console.log(message._request_id);
} catch (err) {
  if (err instanceof Anthropic.APIError) {
    console.log(err.status, err.headers?.get("retry-after"));
  }
  throw err;
}
```